Computer use and browser use toolsets arrived in Anthropic's TypeScript SDK for Amazon Bedrock on 2026-08-19, alongside a note that the Files and Skills APIs had reached general availability. A project that needs either toolset from this package should be on the release that carried these changes, `@anthropic-ai/bedrock-sdk` 0.33.0, or a later one.